**`TextBlockParam` is the block type of non-beta system messages (Claude API: C#, Go, Java)**

`TextBlockParam` represents a text block, and it is the only block type that a non-beta system message holds in the SDK majors for API version `2026-10-21`.

* C# v13: `SystemMessageParamContent` is a string or a list of `TextBlockParam`. A `List<ContentBlockParam>` no longer converts to it.
* Go v2: `SystemMessageParam.Content` has the type `[]TextBlockParam`.
* Java v3: `addSystemMessage` takes a `SystemMessageParam.Content`, and text blocks are passed without `ContentBlockParam.ofText`:

```java
builder.addSystemMessageOfBlocks(List.of(textBlock));
```